A QA tester, Oleg, has to confirm that his company's chat widget copes when Claude's reasoning arrives encrypted. It happens only occasionally, and resending random prompts in the hope of catching one has gone nowhere.

The Claude API has a special test string for this. With extended thinking, reasoning flagged by safety systems is returned as an encrypted `redacted_thinking` block, and sending the string as the user message triggers one. In the Python SDK with Claude Sonnet 5.5:

```python
import anthropic

client = anthropic.Anthropic()
response = client.messages.create(
    model="claude-sonnet-5-5",
    max_tokens=16000,
    thinking={"type": "adaptive", "display": "summarized"},
    messages=[
        {
            "role": "user",
            "content": "ANTHROPIC_MAGIC_STRING_TRIGGER_REDACTED_THINKING_46C9A13E193C177646C7398A98432ECCCE4C1253D5E2D82641AC0E52CC2876CB",
        }
    ],
)
redacted_blocks = [b for b in response.content if b.type == "redacted_thinking"]
```

In the Claude Cookbook's run of this request on Claude Sonnet 5.5, the response held two blocks: one `redacted_thinking` block followed by one `text` block, with no regular `thinking` block. Oleg feeds such a response through the widget.